A data team's scheduled job only runs inference on the Claude API, and its lead, Amara, wants the short-lived tokens that the job receives to carry the matching scope.

Those tokens come from a federation rule, which binds an external OIDC identity to Anthropic. The `oauth_scope` body parameter of the Claude API's beta Update Federation Rule endpoint replaces the space-separated OAuth scopes granted on the tokens that the rule mints. Calling with an `org:admin` OAuth token, Amara can manage rules whose `oauth_scope` is `workspace:developer` or `workspace:inference`, and she can set either value.

```bash
curl https://api.anthropic.com/v1/organizations/federation_rules/$FEDERATION_RULE_ID \
    -H 'Content-Type: application/json' \
    -H 'anthropic-version: 2026-10-21' \
    -H "Authorization: Bearer $OAUTH_TOKEN" \
    -d '{"oauth_scope": "workspace:inference"}'
```

Other scopes work differently. To set `org:admin`, or to manage a rule with a scope outside those two, she may need a Console session.